**Which fields come with a Bash call, and what happens to huge timeouts?**

*I want my Claude Code hook to log shell commands before they run. Also, I figured a call with an oversized timeout gets rejected, so I can ignore those?*

For the Bash tool, which executes shell commands, a PreToolUse hook finds four fields in `tool_input`:

- `command` (string): the shell command, such as `"npm test"`
- `description` (string, optional): what the command does, such as `"Run test suite"`
- `timeout` (number, optional): milliseconds, such as `120000`
- `run_in_background` (boolean): whether the command runs in the background

Your timeout assumption is wrong: a value above the maximum is reduced to the maximum instead of being rejected. To log PowerShell commands on Windows as well, match `Bash|PowerShell` rather than `Bash` alone.